# Why `uv sync` Breaks on tau2-bench

tau2-bench is Sierra's open-source benchmark for agentic tool use, and Anthropic's "Picking the Right Model" workshop offers it as a stand-in eval. The workshop's setup guide, TAU_BENCH_SETUP.md, traces its `uv` install problems to one design choice. The `uv` tool builds a **universal lock**: a resolution that covers the full `requires-python` range and all optional extras. One broken dependency anywhere in `pyproject.toml` therefore breaks `uv sync`, even when it sits in an extra that would never be installed.

The failure the guide's author ranks as most likely comes from the Python range. tau2-bench declares `requires-python = ">=3.12,<3.14"`, so uv resolves a split for 3.13. Some transitive dependencies, such as `aws-sdk-bedrock-runtime`, have no 3.13 wheel, and that split fails even when the active interpreter is 3.12. Passing `--python 3.12` alone does not help, because the lock still resolves for 3.13. The fix is to narrow the line in the local clone:

```toml
requires-python = ">=3.12,<3.13"
```

Next in likelihood is a private PyPI mirror, common in corporate setups, that gates unapproved packages. Its sign is the message `Because there are no versions of <package>` for something that clearly exists on public PyPI. When the package belongs to an unused extra, usually `voice` (for example `aws-sdk-bedrock-runtime` or `livekit-agents`), the fastest path is to delete that whole extra block and remove it from the `all = [...]` meta-extra.

Both fixes edit `pyproject.toml`, and after any such edit the stale `uv.lock` should be deleted before `uv sync` runs again. The guide says not to commit the edits, since they are local workarounds and not upstream fixes. If the problems pile up, it recommends plain `pip install -e .`, which is much more forgiving.